**Which ID goes in the URL for artifact metadata? I have `claude_artifact_abc123`.**

That value is an artifact ID, and the path needs the ID of a specific version. In the Claude API compliance endpoint `GET /v1/compliance/apps/artifacts/{artifact_version_id}`, the path parameter `artifact_version_id` is a string containing the version's tagged ID, which looks like `claude_artifact_version_abc123`. The prefixes tell them apart: `claude_artifact_version_` marks a version, while `claude_artifact_` followed directly by the identifier marks the artifact. A correctly formed request path looks like this:

```
GET /v1/compliance/apps/artifacts/claude_artifact_version_abc123
```

The endpoint then returns metadata for that one version.